**`multiagent_20261001` and workflow runs**

`multiagent_20261001` is a `multiagent` type that lets an agent start a dynamic workflow run without being asked in self-hosted Claude Managed Agents 0.20.0. One run can start up to 1,000 agents, so agents can spend more than they did on 0.18.0. Dynamic workflows are on by default in this release, controlled by the server setting `workflows.enabled`. If you leave them on, limit what a run spends.